Two questions sort out the AWS options for sending PDFs to Claude. First, is Managed Agents needed? That points away from Amazon Bedrock (bedrock-runtime), whose PDF support runs through the Messages API. Second, is a limit to base64-encoded PDFs acceptable? Both Bedrock offerings impose it, including Amazon Bedrock, which does support the two APIs. An application that wants the Messages API and Managed Agents with no base64-only rule ends up at Claude Platform on AWS. Every model handles PDFs on all three.